Dmitri, a freelance web developer, pays for Claude Pro and recently began running Claude Code from the same account. He wants to read how Anthropic protects his personal data, but he is unsure whether a coding tool falls under consumer or business terms.

The Anthropic Privacy Center article "How does Anthropic protect the personal data of Claude users?" is the right one for him. It addresses the consumer products, such as Claude Free, Pro and Max, and it also applies when accounts on those plans use Claude Code. Because Dmitri uses Claude Code from a Pro account, its protections describe his case. If he later worked with a commercial product such as Claude for Work or the Anthropic API, he would need the separate article written for commercial products.